After tidying a launch script, Gareth, a support engineer, finds that his containerized MCP testing tool no longer loads or saves credentials. He worries that it has quietly begun storing them unencrypted.

It hasn't. When something is wrong with its encryption key, the MCP Inspector refuses to read or write the secrets file, `secrets.json`, rather than falling back to plaintext. The refusal happens if the key file is missing, unreadable or empty, and also if both `MCP_INSPECTOR_SECRET_KEY` and `MCP_INSPECTOR_SECRET_KEY_FILE` are set.

The Inspector states the reason in two places: the log and the footer of the settings dialogs. Gareth checks there and sees that his edit left both variables in place. He removes `MCP_INSPECTOR_SECRET_KEY` and keeps `MCP_INSPECTOR_SECRET_KEY_FILE`, the preferred way to pass the key, pointing at the same key as before.